# Design Note: History Management for a Long-Running Agent on Claude Opus 5.6

**Context.** Our agent is moving from Claude Opus 5.5 to `claude-opus-5-6`. It uses two beta features, compaction and context editing, mixes server tools with client tools, and sometimes routes a turn to another model. Each of these behaves differently on the new model, and the differences can matter even when the API returns no error.

**Decision 1: budget output for compaction.** Compaction has the model write a summary of the conversation. Summaries from Claude Opus 5.6 run longer than those from Claude Opus 5.5, and a low `max_tokens` can truncate the summary or leave it missing. We will set `max_tokens` with room for it.

**Decision 2: save tool results early.** Context editing can clear old tool results out of a conversation. Claude Opus 5.5 is warned before that happens, while Claude Opus 5.6 receives no warning. The agent can't treat a warning as its cue to save, so we will verify that it records needed results before they are cleared.

**Decision 3: test mixed tool calls.** A single response from Claude Opus 5.6 contains both server tool calls and client tool calls more often than one from Claude Opus 5.5. We will test the tool loop against responses that hold both kinds.

**Decision 4: keep the full history across model switches.** Thinking blocks, which contain the model's reasoning, carry over from Claude Opus 5.5 to several other models. Blocks from Claude Opus 5.6 don't, and the API drops them from requests to other models. Our router will leave them in the history that it sends, so that Claude Opus 5.6 can read them when a conversation switches back.